**Nonstandard keywords, failed schemas, and MCP server names on Claude Sonnet 5.6**

Nonstandard keywords come out of the schemas used for structured outputs or strict tools when code moves to Claude Sonnet 5.6. Code that uses either feature also needs a path for output that fails its schema. MCP servers get a separate fix: a server that the API rejects is given a new name. All three steps appear on the checklist of every starting model, from Claude Sonnet 5.5 back to Claude Sonnet 4 and Claude Haiku 4.5.